A journalist is working through a city council's annual report, which mixes paragraphs with spending tables. She needs the wording and the rows of figures. Anthropic's `pdf` skill, in the anthropics/skills repository, assigns text and table extraction to the Python library pdfplumber.

```python
import pdfplumber

with pdfplumber.open("document.pdf") as pdf:
    for i, page in enumerate(pdf.pages):
        print(page.extract_text())
        tables = page.extract_tables()
        for j, table in enumerate(tables):
            print(f"Table {j+1} on page {i+1}:")
            for row in table:
                print(row)
```

The file is opened in a `with pdfplumber.open("document.pdf") as pdf:` block, and its pages are in `pdf.pages`. For each page, `page.extract_text()` extracts the text with layout, while `page.extract_tables()` returns the tables found on that page. Each table can be iterated row by row, so the journalist sees every spending line labelled with its table and page number.